Why did the astronomy Q&A bot call a planet a star? A contractor opens the exported traces to read the exchange and finds spans without any question or answer text. She confirms that the export is set to **Full content**, saves it again, and nothing changes.

That setting belongs to the OpenTelemetry destination, which tells the Claude API where to send its spans, the records of model requests and tool uses. One possible explanation lies at the organization level. When spans have no prompts or responses although the destination is set to **Full content**, the organization might have a HIPAA or FERPA data-handling restriction with Anthropic. Her next step is to find out whether such a restriction applies to the organization. HIPAA organizations can export metadata, so spans arriving without text would fit that case.